A data analyst notices the creature on her desk gadget suddenly bouncing amid confetti in the middle of a long working session. She hasn't pressed a button or moved it, and she'd like to know what set it off.

Her gadget is the example desk pet from Anthropic's claude-desktop-buddy repository, an ESP32 device that connects to the Claude desktop app over Bluetooth Low Energy. Confetti and bouncing are the look of the `celebrate` state, one of the pet's seven states. Its trigger is a level up, and a level up happens every 50K tokens.

The token count, rather than anything she did with her hands, explains the display. If she later builds a custom GIF character, the clip for this moment goes under the `celebrate` key in the `states` object of the pack's `manifest.json`, as in `"celebrate": "celebrate.gif"`.